**One bad value, zero saved settings**

A request that pairs a valid `model` with `instructions` longer than 8,192 characters saves neither, and the valid value has to be sent again along with the corrected one. If that request was also the one that set up the Slack channel, the setup remains in place even though its settings were dropped. This is how the Claude Tag API (beta, Claude Enterprise only) handles a refused value in a `settings` object.